The NIH/FDA protocol template in the clinical-trial-protocol skill (anthropics/healthcare repository) suggests inclusion criteria to consider in Section 5.1: provision of appropriate consent and assent, willingness and ability to participate in study procedures, age range, health status, specific clinical diagnosis or symptoms, background medical treatment, laboratory ranges, and use of appropriate contraception. It adds that further criteria should be included as appropriate for the study design and risk.